Priya runs platform engineering at a logistics startup. Months ago she registered her CI system as a trusted identity provider for her Anthropic organization, and now she wants to change one setting on it without re-entering the rest.

The Claude API's beta Update Federation Issuer endpoint does this. A federation issuer is an external OIDC identity provider that the organization trusts. `POST /v1/organizations/federation_issuers/{federation_issuer_id}` updates one partially, and the path parameter picks which. All six body parameters are optional: `check_jti`, `issuer_url`, `jwks`, `jwks_polling_disabled`, `max_jwt_lifetime_seconds` and `name`. Priya sends only the one she needs:

```bash
curl https://api.anthropic.com/v1/organizations/federation_issuers/$FEDERATION_ISSUER_ID \
    -H 'Content-Type: application/json' \
    -H 'anthropic-version: 2026-10-21' \
    -H "Authorization: Bearer $ACCESS_TOKEN" \
    -d '{"max_jwt_lifetime_seconds": 3600}'
```

`$ACCESS_TOKEN` holds an OAuth access token with the `org:admin` scope, because Admin API keys are not accepted. Sending `jwks` replaces the whole key configuration, and archived issuers cannot be updated.